Imagine two scripts editing one resource through the Claude Tag API, which Claude Enterprise organizations use in beta. If the first script's edit finishes in the gap between the second script's read and its write, that edit triggers no conflict error. If instead the resource is altered or removed while the second script's request is still running, that request can fail. The script should then fetch the resource afresh and decide whether its change is still wanted before sending it again. The failure in that case is a `409` carrying no error code.